**Covered Model retention on each platform**

Covered Models (Claude Fable 5.2, 5.1 and 5, Claude Mythos 5.2, 5.1 and 5, and Claude Opus 5.6) carry their 30-day data retention requirement to every platform that offers them. The handling of the retained data varies:

| Platform | Retained data |
|---|---|
| Claude API, including Claude Platform on AWS | Handled by Anthropic |
| Amazon Bedrock | Stays within the cloud provider's environment |
| Google Cloud's Agent Platform | Stays within the cloud provider's environment |

For the last two, each platform's own documentation gives the enablement steps.